Farmers text crop questions to a small advice service, and its backend calls the first-party Claude API through a hand-written HTTP wrapper. The cooperative that runs it wants the usage on its AWS bill, and the maintainer needs to know which lines of the wrapper to edit.

Claude Platform on AWS, Anthropic's platform reached through an AWS account, serves the Claude API at `/v1/{endpoint}`. Request bodies and responses therefore keep the shapes the wrapper already builds and parses. Three edits remain:

1. The base URL becomes `aws-external-anthropic.{region}.api.aws`.
2. Authentication switches to AWS IAM (SigV4 request signing) or a Claude Platform on AWS API key.
3. Inference and resource requests carry the `anthropic-workspace-id` header.

The maintainer should also confirm that every feature the service uses is supported, because some platform features differ on Claude Platform on AWS.